**My plan for a regenerated GitHub token was to delete the Claude Managed Agents session and create another one with the repo mounted again. Is that really necessary in Ruby?**

No, the token can be replaced on the session that you already have. A mounted repository is a session resource, and `client.beta.sessions.resources.update` sets a new `authorization_token` on it. Watch the argument order: the resource ID is the positional argument, while the session ID goes in the keyword `session_id:`. In the code below, `repo_resource_id` is the ID of the mounted `github_repository` resource, which `client.beta.sessions.resources.list(session.id)` lets you look up.

```ruby
client.beta.sessions.resources.update(
  repo_resource_id,
  session_id: session.id,
  authorization_token: "ghp_your_new_github_token"
)
```